# Worked Example: Reading a Remote Cowork Transcript with the Claude Compliance API

Suppose a developer is writing a script that prints the transcript of one Cowork session hosted in the cloud. In the Claude Compliance API these are called remote sessions, meaning Cowork sessions that run in Anthropic-managed cloud environments.

The script begins by listing them. The result spans the organizations that the key may read.

```
GET /v1/compliance/apps/sessions/remote
```

Once the developer has settled on a session, the script requests that session's messages:

```
GET /v1/compliance/apps/sessions/remote/{claude_remote_session_id}/messages
```

The transcript that comes back holds the user's prompts, the assistant's responses, and the tool calls with their results. No images or thinking blocks appear in the printout, which is expected, because this endpoint does not include either.

Partway through the output, one user message contains a `text` block that is empty and carries `added_as_context: true`. The block is empty on purpose. Claude's apps add some notes for the assistant to a user's message without showing them to the user, and some of those notes are withheld from the transcript. The empty block with the flag marks a note of that kind.

Withholding does not cover everything that the apps add. Other added text is returned in full, so the script can print it like any other content. To keep the output readable, the developer has the script print a short placeholder whenever it meets an empty `text` block with `added_as_context: true`.